Thumbs-up ratings in a veterinary study app are grouped by model, using a constant that the Python code stores when it builds the request. After declined questions began going to a second model, some ratings were credited to a model that never wrote the reply.

With server-side fallback, a beta feature of the Claude Messages API, the model that answers can differ from the model that was requested. The response names the one that answered in its `model` field, so the app should store `response.model`:

```python
response = client.beta.messages.create(
    model="claude-opus-5-6",
    max_tokens=1024,
    fallbacks="default",
    messages=[{"role": "user", "content": "Which plants are toxic to cats?"}],
    betas=["server-side-fallback-2026-07-01"],
)
print(response.model)
```

If `claude-opus-5-6` declines and a fallback model answers, the printed ID is the fallback model's. The app also skips responses whose `stop_reason` is `refusal`, since those contain no answer to rate.